**I keep seeing Claude Code artifacts used for dashboards. Is there a fixed list of templates, or what can I really make with one?**

The scope follows from the format: a Claude Code artifact is a web page, published from your session to claude.ai, so anything you can express in HTML, CSS, and inline JavaScript is in scope. Dashboards are one common pattern, alongside annotated diffs, side-by-side comparisons of options, and pages with sliders or toggles.

To get one, name the feature or describe the visual output you want in plain language. An internal tool that needs a backend is the wrong fit and belongs on your own infrastructure. Artifacts are available on Pro, Max, Ultra, Team, and Enterprise plans.